Lucía wants to know whether her engineers start sessions from the browser, the desktop app, or their phones. She added a line to her end-of-session script to record it, and now the script, which uses `set -u`, sometimes dies on an unset variable.

The script is the `post-session` lifecycle hook on a Claude Code self-hosted environment runner (public beta, Team and Enterprise plans), run after the Claude Code child exits. On Claude Code v2.1.229 or later, the runner sets `CLAUDE_RUNNER_CLIENT_PLATFORM` to the client surface that created the session, such as `web_claude_ai`, `desktop_app`, or `ios`. The variable is unset when the session has no recorded or recognized surface, which is what trips `set -u`. She should reference it with an empty default:

```bash
set -u
echo "$CLAUDE_RUNNER_SESSION_ID ${CLAUDE_RUNNER_CLIENT_PLATFORM:-}"
```

With this form, sessions lacking a surface produce an empty value instead of an error.